`proxy.url` is a setting in `config/tunnel-client.yaml` on a Docker Compose install of a Claude Enterprise MCP tunnel, and its value should be `http://mcp-proxy:8080`. Check it when the tunnel client's diagnostic command, `doctor`, fails its `local proxy` check. That setting check is specific to Docker Compose. On Helm and Docker Compose alike, also take the error from the proxy's logs and look it up among the proxy errors. Research preview tunnels follow this only on release 3.0.0 or later.